A marketing lead training a new colleague wants one rule of thumb to explain why their video assistant sometimes offers buttons and sometimes waits for typed comments before spending credits. The QuickDesign skill, from the quickdesign plugin in anthropics/claude-plugins-community, gives that mental model in its `confirmation-rules.md` reference. The `AskUserQuestion` tool, which shows a clickable picker with each option's tradeoff, is for "forks in the road", meaning choices between alternatives such as model, style, aspect ratio, or regenerate versus proceed. Plain prose pauses are for "open-ended review", where the user looks at something and responds in their own words. Picking between Seedance 2.0 R2V and Kling 2.1 Standard is a fork, while saying what to change in an edited image is review. The reference counts each form as a pause for the user's confirmation: "Both are confirmation gates; they're just different shapes."